`/rooms/{roomId}/tags` is the Zoom Rooms API path for the tags on one Zoom Room. `PATCH` assigns tags to the room under the operation ID `AssignTagsToAZoomRoom`, and `DELETE` un-assigns tags from the room under the operation ID `unassignZoomRoomTag`.

```
PATCH  https://api.zoom.us/v2/rooms/{roomId}/tags
DELETE https://api.zoom.us/v2/rooms/{roomId}/tags
```

The Zoom plugin's `rooms.md` reference in anthropics/knowledge-work-plugins lists both in its Zoom Rooms Tags group.